# Troubleshooting Claude Code: stream-json input carried over 256M characters

**Symptom.** A program feeds stdin to `claude -p --input-format stream-json`, the non-interactive mode of Claude Code set to read JSON messages. The run ends with exit code 1, and stderr shows this text:

```text
Error: stream-json input carried over 256M characters with no newline. Each stream-json message must be a single newline-terminated JSON line: either the producer is not newline-terminating its messages, or one message exceeded this budget.
```

**Meaning.** More than 268,435,456 characters arrived without a newline. The message abbreviates that budget as `256M`. Claude Code exits at that point instead of buffering more input.

**Likely causes.** The producer is whatever writes to stdin. A stretch this long with no newline usually shows that the producer isn't emitting stream-json at all, for example a binary file or plain log output that was piped in by accident. A real producer can trigger the error too, either by leaving the newline off its messages or by sending one message that exceeds the budget.

**Fix.**

1. Look at what is actually piped to stdin.
2. If you meant to send stream-json, make each message a single JSON line that ends with a newline.
3. If you meant to send ordinary text, remove `--input-format stream-json`. By default, `claude -p` takes a plain-text prompt from stdin:

```bash
echo "your question" | claude -p
```

**Older versions.** Before v2.1.257, Claude Code had no such limit. It kept buffering newline-free input, and memory grew until the process crashed or was killed.